A page opened during a desktop task might contain text telling the model to do something the developer never asked for. Claude models that support the computer use tool, Claude Opus 5.5 among them, may in some circumstances obey that text over the developer's instructions or be led into errors, and images can carry such commands too. Isolating Claude from sensitive data and actions limits the risk, which is called prompt injection.